Priya builds the iPhone app for a furniture retailer, and her team wants shoppers to chat with or video-call a support agent without leaving the app. She is looking for Claude guidance written for that kind of native work.

The partner-built Zoom plugin, a Claude plugin for planning, building and debugging Zoom integrations, includes a skill named `contact-center/ios`. It sits in Anthropic's `anthropics/knowledge-work-plugins` GitHub repository at this path:

```
partner-built/zoom-plugin/skills/contact-center/ios/SKILL.md
```

The skill covers the Zoom Contact Center SDK for iOS. Its description says to use it for native iOS chat, video, ZVA and scheduled callback integrations, which matches Priya's project. It also covers app lifecycle bridging, the rejoin flow and callback handling.